**Code review: three speed changes in one pull request**

The pull request reworks a support agent's Python call to the Claude API (Anthropic Python SDK). It switches the model to Claude Haiku 5.5, sets effort to `low`, and shortens the prompt, all in one commit:

```python
import anthropic

client = anthropic.Anthropic()

message = client.messages.create(
    model="claude-haiku-5-5",
    max_tokens=1024,
    output_config={"effort": "low"},
    messages=[
        {
            "role": "user",
            "content": "Reply to this ticket in 3 sentences: [ticket text]",
        }
    ],
)
print(next(block.text for block in message.content if block.type == "text"))
```

**Comment 1: the individual choices are reasonable.** Claude Haiku 5.5 offers the fastest response times. Effort is its main control for speed and cost, and `low` is the cheapest and fastest level. Keep room in `max_tokens` for thinking.

**Comment 2: please split the commit.** If replies get worse, we cannot tell which edit caused it. The Claude Cookbook has a runnable notebook, "latency optimization on the Claude API" (https://platform.claude.com/cookbook/latency-optimization-latency-optimization), that shows the method I would like us to follow. It constructs a latency eval, meaning a repeatable test of how long responses take, for a sample agent. It then introduces latency reduction techniques singly and confirms that output quality has stayed above a threshold.

**Comment 3: attach test results.** The description says "feels faster" and gives no numbers. Open this repository in Claude Code and run `/claude-api latency-optimize`. That command belongs to the Claude API skill, and it tries out changes that cut the time an application spends waiting on the Claude API without lowering output quality.

**Verdict.** Changes requested: one technique per commit, each with a timing result and a quality result.